**Q: Long prompt, cache miss. Can the Claude API tell me how much of it missed?**

It can, through cache diagnostics, a feature Anthropic announced in public beta on May 13, 2026. When a Messages request misses the prompt cache, cache diagnostics reports how many tokens missed the cache. The token count comes in addition to `cache_miss_reason`, which shows whether the model, system prompt, tools, or messages changed from the previous turn. According to Anthropic, the count is there "so finding the cause in a long prompt isn't guesswork." You request the diagnosis by passing `diagnostics.previous_message_id` and sending the beta's `cache-diagnosis-2026-04-07` header.